One GPU machine under the user's control is sufficient for a first run of de novo binder design in Claude Code, while scaling out calls for a Kubernetes namespace or a Slurm partition that has GPUs. Hardware is only part of it: somebody must also be able to set up open-source design and structure-prediction tools, directly on that machine or inside a container image. Both conditions are stated in the guide to Binder Gauntlet, a skill in the `anthropics/life-sciences` marketplace.